A changelog-writing service carries an awkward fallback. Believing that live tool input works only on the Claude API, its developer splits long release summaries into many small tool calls whenever a customer connects through a cloud provider.

That branch can be deleted. Fine-grained tool streaming, which delivers a tool's input as it is generated without server-side buffering or JSON validation, is not limited to the Claude API. The Messages API also provides it, for all models, on these platforms:

- Amazon Bedrock
- Amazon Bedrock (bedrock-runtime)
- Claude Platform on AWS
- Claude Models on Google Cloud (Anthropic managed)
- Claude Models on Google Cloud (Google managed)
- Microsoft Foundry

One summary tool with `eager_input_streaming` set to `true`, used in a streaming request, replaces the splitting logic. The service must still handle partial or invalid JSON, including input truncated by a `max_tokens` stop.